Priya caters weddings and office events. Her bids open with a paragraph about her kitchen, and she suspects clients skim past it looking for something else.

According to the proposal-builder skill in Anthropic's Small Business plugin, customers scan for whether the vendor actually understood the job. The skill says most proposals fail that test in the first paragraph.

Its answer is a section called "What you asked for", placed right after the header. The section restates the customer's need in two or three sentences, in the customer's own words, pulled from discovery, meaning the earlier exchange about what the customer needs. If a client told Priya she wants a buffet that staff can eat between shifts, that phrasing is what the section repeats. The skill states that this section is not filler.